A publishing assistant keeps manuscript notes in Zoom and asks a developer friend for a way to get a copy out by script and to check how the job is going. The Zoom Docs API handles this with its two Export operations, recorded in the Zoom plugin's reference in Anthropic's knowledge-work-plugins repository.

```
POST https://api.zoom.us/v2/docs/exports
GET  https://api.zoom.us/v2/docs/exports/{exportId}/status
```

The first call, `Createafileexport`, creates a file export. The second, `Getfileexportstatus`, gets the status of a file export, with the export's identifier in place of `{exportId}`. Both paths sit under `/docs/exports` and contain no `{fileId}`. Before writing the script, the friend checks each operation's page on the Zoom API Hub, because scope names are defined per operation and are frequently granular.